A stand-up comic copies overheard phrases out of message threads and pastes them into a notes file he never rereads. He would prefer to drop them into a panel on his home screen. Some custom widgets in Claude for Android (beta, on Pro, Max, and Ultra) take text, up to 500 characters at a time.

There are two ways in. He can type into a sheet that the Claude app shows, or choose "Send to widget" from another app's share menu or text menu. What he types or shares can go to Claude, a connected app, or a site he allowed, and the sheet says where. For that reason he should be mindful of what he enters and avoid sensitive information like passwords or verification codes.